**Telling a Zoom scribe batch job where to read and write**

A batch job in the Zoom plugin's scribe skill usually needs two storage locations: where the input is, given as a prefix or a file URI, and where the output transcripts should go. Developers take these values from the way they have designed the paths in their own cloud storage. According to the scribe environment-variable reference in the partner-built Zoom plugin (anthropics/knowledge-work-plugins), the input location goes in `S3_INPUT_URI` and the transcript destination goes in `S3_OUTPUT_URI`.